**I assumed handling a refusal always means two requests from my side. Still true?**

Not if you use server-side fallback. With this Claude Platform feature, the API itself retries a refused request on a different model and returns one response. The retry takes place inside the API call you already made, so your client has no second request to send.

The feature is in beta and needs the beta header `server-side-fallback-2026-07-01`. In the Python SDK, you pass it as `betas=["server-side-fallback-2026-07-01"]` to `client.beta.messages.create`, together with `fallbacks="default"`. It works on supported models such as `claude-opus-5-6`, on the Claude API and on Claude Models on Google Cloud (Anthropic managed). Keep a path for failures, though: a response can still finish with the stop reason `refusal`, which means no model answered.